**Q: Doesn't the graphing skill let Claude pick whichever typeface it thinks suits each chart?**

It does not. In the graphing skill of Anthropic's claude-tag-data-viz plugin, the chart font defaults to Inter. The skill names two conditions under which it changes: the user names a typeface, or the destination for the chart has a documented brand font. Without either of those, the font stays Inter. Typography is one of the parts that chartkit, the skill's kit of chart primitives, keeps consistent across every chart. The chartkit functions `theme(bg, font)` and `write_html(out, data, component_js, title, bg, font)` both take a `font` argument.